Anthropic SDK middleware, the hook that runs code around each HTTP request, executes on every attempt to send a request. When the SDK retries automatically, the retry passes through every middleware again. A middleware that logs or times requests therefore records once for each attempt, which is different from once for each API call.